**In review** marks a submitted Linked billing app (Claude Platform OAuth, beta) until Anthropic reaches a decision. On approval the app goes live, and three things change in the Claude Console: the status becomes **Active**, **Who can link** reads **Any Claude user**, and the **Test users** list is hidden. Connections that test users made remain. Organizations that Anthropic invoices for API usage (invoiced billing) don't have their apps reviewed.